A teardown script at an event-ticketing company deleted the Amazon S3 bucket that its Claude workspace had been using. The quickest patch seems obvious to the developer: create an empty bucket with the identical name so that existing settings line up.

That shortcut is ruled out for customer-owned storage in Enterprise Frontier Safeguards (EFS), in beta on Claude Platform. A deleted bucket that a workspace has used must not be created again under the same name while its storage destination is still listed. The list is **Storage destinations**, on the Data retention page of the Claude Console with **Organization** selected. The developer should set up a new bucket with a new name. If Anthropic has been unable to write for more than about an hour, the Anthropic account team should also be told at once.